A security fix with no test behind it carries two risks: it can silently regress, and it can be hard to show retroactively that the bug ever existed. Both are addressed by writing the test first. It must fail on the unpatched code, then pass once the fix is in place, with nothing else broken along the way. This test-driven approach to patching vulnerabilities is the one Anthropic recommends in "Using LLMs to secure source code," its May 27, 2026 guide.